The Go SDK tool runner, a beta helper that runs the Claude API tool-use loop, does not currently let an application intercept a tool error on its way to Claude. A handler is the Go function that implements a tool. If it returns an error, the runner internally builds a tool result with `is_error: true` from that error. Customizing the error content therefore happens in the handler itself: catch the error there and return a result in place of the error.